**The Share button is gone from a plugin I made in Claude**

*I'm fairly new here. I created this plugin myself, we're on an Enterprise plan, and a colleague mentioned that plugins and skills got switched off for the company. Is that related?*

It is. When plugins and skills are turned off for a Claude organization, **Share** is missing even from a plugin that you created or uploaded yourself. An Owner is the one who can turn plugins and skills back on for the organization, so ask an Owner to do that before you try to share. This applies to Team organizations as well as Enterprise ones.